**`user.message` in place of `user.define_outcome`**

`user.message` is the event that carries a task description to a session on a self-hosted Claude Managed Agents server. It takes over from `user.define_outcome`, which that server answers with a `400` error because outcomes, where a grader checks the work against a rubric, aren't available there. With the Python SDK:

```python
import os

from anthropic import Anthropic

client = Anthropic()
client.beta.sessions.events.send(
    os.environ["SESSION_ID"],
    events=[
        {
            "type": "user.message",
            "content": [{"type": "text", "text": "Fix the failing test and explain the cause."}],
        },
    ],
)
```